Web fetch's `max_content_tokens` parameter protects a Claude API application from accidentally retrieving content that would consume excessive tokens. Fetched content is billed as tokens, so size matters: an average 10 kB webpage uses about 2,500 tokens, a large 100 kB documentation page about 25,000, and a 500 kB research paper PDF about 125,000. Pick a limit that matches the use case and the budget. In the Messages API, the parameter goes on the `web_fetch` tool entry.